A vineyard-management software company has set aside a learning week before adding Claude to its harvest-planning product. The staff engineer organizing it needs a reading list that suits a mixed group and wants to know what official material exists.

The Claude Platform documentation names five learning resources, and together they can form the list:

- Quickstarts: deployable applications built with the Claude API (https://github.com/anthropics/claude-quickstarts).
- Courses: step-by-step lessons on building with Claude (https://academy.claude.com/courses).
- Claude Cookbook: replicable code samples and implementations (https://platform.claude.com/cookbook).
- Use case guides: in-depth production guides for common use cases (https://platform.claude.com/docs/en/about-claude/use-case-guides/overview).
- Glossary: key terms and concepts for Claude and language models (https://platform.claude.com/docs/en/about-claude/glossary).

She can send newcomers to the Courses and Glossary, hands-on builders to the Quickstarts and Cookbook, and whoever owns the production launch to the use case guides.